**Retrieving or removing a single skill version**

To look up one particular version of a skill in the Claude platform's Skills API, a client fills in both the skill ID and the version and sends **GET** to `/v1/skills/{skill_id}/versions/{version}`. The endpoint's name is Get Skill Version. Sending **DELETE** to that path removes the version instead, through the endpoint named Delete Skill Version.

```
GET    /v1/skills/{skill_id}/versions/{version}
DELETE /v1/skills/{skill_id}/versions/{version}
```